What does a Gradle build need before Java code can import `AnthropicOkHttpClient` and talk to the Claude API? It needs a single `implementation` dependency on Anthropic's SDK for Java. Version 3.24.0 of that SDK is declared with the group, the artifact and the version joined by colons, giving `com.anthropic:anthropic-java:3.24.0`, as shown here:

```groovy
implementation("com.anthropic:anthropic-java:3.24.0")
```